# Joining and hosting on iOS: two Meeting SDK scenarios compared

The Zoom plugin is a partner-built Claude plugin for planning, building and debugging Zoom integrations, kept in Anthropic's knowledge-work-plugins repository on GitHub. Its Meeting SDK skill has an iOS file, `skills/meeting-sdk/ios/scenarios/high-level-scenarios.md`, that outlines three kinds of app: a telehealth client app, an internal host app, and a branded custom in-meeting experience. The first two make a useful pair, because one user enters a meeting as an attendee and the other starts it as host.

| Aspect | Telehealth client app | Internal host app |
|---|---|---|
| Way into the meeting | Attendee join | Host start flow with `ZAK` |
| Gate that the app applies | Strict permission prompts | Host privilege confirmation before moderator tools are enabled |
| Further behavior | Waiting-room and status callbacks guide the user experience; app-level diagnostic events are recorded for support triage | Policy checks cover recording and participant management |

On the telehealth side, the design follows a person who is joining. Callbacks, meaning notifications that the app receives about the waiting room and about status, drive a guided UX. The app also keeps its own record of diagnostic events so that support can triage a problem.

The internal host app concentrates on authority. Starting through the host flow with `ZAK` is listed separately from turning on moderator tools, and those tools stay off until host privilege has been confirmed. Recording and the management of participants are each subject to policy checks.